**Document types in the Claude API citations feature**

The citations feature of the Claude API returns the passages that support each claim Claude makes about a document. It accepts three document types: plain text, PDF, and custom content. They differ in chunking, which is how a document is divided into citable units, and in how a citation records its location.

Plain text documents suit simple text and ordinary prose. The API splits them into sentences automatically, and a citation locates its passage with character indices, which count from 0.

PDF documents suit PDF files that contain text. The API first extracts that text and then chunks it by sentence, as it does for plain text. The location format is different: a PDF citation gives page numbers, and the first page is page 1.

Custom content documents are intended for lists, transcripts, specially formatted material, and cases that call for more granular citations. The API applies no additional chunking to them, so the developer's own division of the text stands. Their citations use block indices, which count from 0.

| Type | Chunking | Location |
| --- | --- | --- |
| Plain text | Sentence | Character indices, 0-indexed |
| PDF | Sentence | Page numbers, 1-indexed |
| Custom content | None added | Block indices, 0-indexed |

Delivery is a separate question from type. A document can travel directly in the message as base64 data, text, or a URL. It can also be uploaded through the Files API and referenced by its `file_id`.